**One ticket, several problems. How does my Claude API classifier on `claude-haiku-5-5` know which to route on?**

Without guidance it might not. If a customer presents multiple issues in a single interaction, Claude might have difficulty identifying the primary concern, and the ticket can end up misclassified.

Clarify how your intents are prioritized, and state that order in the classification prompt. Suppose a customer asks about an invoice and also requests a refund. If your team decides that Refund Requests outrank Invoice Clarification, say so explicitly. The ordering is yours to define. Once it is in the prompt, Claude can better rank the intents that it extracts from a ticket and pick out the primary one.